**Q: We're sketching a Zoom integration, and my teammate wants to wire in every SDK up front just in case. Would Claude's Zoom plugin agree with that?**

No. The choose-zoom-approach skill in the partner-built Zoom plugin (from Anthropic's knowledge-work-plugins repository) works from the opposite principle. Its opening instruction reads: "Pick the smallest correct Zoom surface for the job, then layer in only the supporting pieces that are actually required."

A "surface" here is one of Zoom's integration options, such as the REST API, Webhooks, the Meeting SDK or Zoom MCP. The order matters: the smallest surface that correctly does the job comes first, and a supporting piece joins only when it is required. An SDK included just in case does not meet that condition.